**Choosing how to follow a Managed Agents session**

Two questions decide how your Python code should track a Claude Managed Agents session: how long the agent will work, and whether your process can hold an HTTP connection open. A task lasting more than a few seconds that you want to watch live points to streaming, through `client.beta.sessions.events.stream`. A brief task, or production code that should avoid a long-lived connection, points to polling with `client.beta.sessions.events.list`.

```python
# live progress on a longer task
with client.beta.sessions.events.stream(session.id) as stream:
    for ev in stream:
        print(ev.type)

# no long-lived connection: call this repeatedly
events = client.beta.sessions.events.list(session.id).data
```